**Can a key that's still `pending` already have an error on it? I assumed errors only came with `failed`.**

It can. In Google-managed data controls, the beta Claude API settings for Claude on Google Cloud's Agent Platform, a `pending` region status for a customer-managed encryption key (CMEK) includes an `error` field that is a string or `null`. When it is a string, it tells you why the latest validation attempt failed. It stays `null` as long as no attempt has failed. The `failed` status is a separate state: there the region has stopped retrying validation before the key passed, and its `error` is always a string.